# On-call runbook: response alerts for the Claude Haiku 5.5 summarizer

Our summarizer calls the Messages API with `claude-haiku-5-5` and has never sent a `thinking` field. On this model, leaving the field out means adaptive thinking is active. Only `thinking: {"type": "disabled"}` switches it off.

**Alert A: parser finds no text in the first content block**

1. Inspect the `type` of the first block. A Claude Haiku 5.5 response can open with thinking blocks ahead of the answer.
2. Find any code path that indexes content by position and change it to filter on `type`.

**Alert B: `stop_reason` is `"max_tokens"` and the summary is blank**

1. Check the route's `max_tokens` value. Thinking is charged against that limit, so a small one can be spent before any text is written.
2. Apply one of two fixes: increase the limit, or lower `output_config.effort`, the setting that controls how much the model thinks.

**Alert C: summaries end mid-sentence**

1. See whether the limit was tuned while we ran Claude Haiku 4.5. Claude Haiku 5.5 uses the tokenizer of Claude 4.7 and later models, under which identical text becomes roughly 30 percent more tokens. The real figure varies with content.
2. Treat the old limit as too tight until measured. A summary that took 1,000 tokens before could need around 1,300 now.

**Not a cause:** the tokenizer change leaves the structure of requests, responses and streaming events as it was, so there is no new schema to chase on its account.